Ibrahim has shut down the old machines that ran his team's Claude Code sessions and is eager to boot new ones, planning to add the firewall restrictions right afterward. He also wants a quick way to confirm that the restrictions took hold.

With the self-hosted Agent Proxy (public beta), the restrictions come first. The egress rule, which limits what Claude Code self-hosted runners can reach, must be applied by the runners' own tag, account, or pod selector before any runner it selects starts. Each time Ibrahim starts a runner, he gives it the proxy's address and hosts entry.

For a runner directly on a VM, this command shows the rule:

```bash
sudo nft list table inet claude_runner
```

He checks that the rule is loaded and that it lists the proxy's address.